One tool is still out of Claude's reach when a nonprofit's operations lead sets Claude up to learn where her organization stores things. Connecting it falls to her as the user. She does this after Claude's rounds of questions and before the map of where things live is stored in memory. Claude Academy shows the step in the tutorial "Claude for nonprofits in action: getting started."